**Q: voyage-context-4 lists a 120,000-token context, so I can always send around 100,000 tokens in a call, correct?**

Only under one condition. For Voyage AI's contextualized chunk embedding models, `voyage-context-4` and the previous-generation `voyage-context-3`, the 120,000-token limit applies when you set `enable_auto_chunking` to `true`.

In any other case the ceiling drops to 32,000 tokens. That lower figure is a total across all inputs, so it is not a separate allowance for each chunk. A hundred chunks of 1,000 tokens each add up to 100,000 tokens, well over the cap.

For your 100,000-token payload, set `enable_auto_chunking` to `true` when you use `contextualized_embed()`, the method for these models. Otherwise, keep the combined token count of the inputs at or below 32,000.